A growth analyst, Sofia, launched a new reminder feature in a fitness app last month. Her manager wants to know how people are actually using it, and she would like Claude to work from the numbers her company already collects.

Anthropic's product-management plugin includes two MCP connections, meaning links between Claude and outside tools, for product analytics: Amplitude and Pendo. According to the plugin's README, this category covers usage data, metrics, and behavioral analysis.

If Sofia's company tracks its product in Amplitude or in Pendo, she can connect that tool. The plugin also has a `/metrics-review` command, described as reviewing and analyzing product metrics. If her company uses neither tool, she has two routes: check the plugin's CONNECTORS.md file for alternative tools in the category, or provide the data manually.